**`std::wstring` and the Zoom Video SDK command channel**

`std::wstring`, used consistently, is the fix that the partner-built Zoom plugin's Windows Video SDK example gives for Unicode issues on the command channel, the feature for custom messages between participants. The example traces such issues to an encoding mismatch. Consistency extends to literals, which should be wide string literals written with the `L` prefix:

```cpp
m_cmdChannel->sendCommand(user, L"message");  // Wide string literal
```